Two settings of a remote or web search MCP server can vary by operating system in Claude Desktop on 3P: `headersHelper` and `headersHelperArgs`. The first gets a per-system value only when the entry itself also defines it. Five can vary for a local `stdio` server: `command`, `args`, `env`, `envHelper` and `envHelperArgs`. In both cases the per-system values go in the `managedMcpServers` entry's `platformOverrides` object.

```json
"headersHelper": "C:\\Tools\\headers.cmd",
"platformOverrides": {
  "darwin": { "headersHelper": "/usr/local/bin/headers.sh" }
}
```